**Q: My Claude Tag API client expected one source object per setting and broke on `instructions`. Is that a bug?**

It's intended. In the Claude Tag API (beta, Claude Enterprise organizations only), instructions from every level are joined, so several levels can be responsible for the value. The `instructions` entry in `sources` is therefore a list naming each level that contributes text, ordered broadest first. If no level contributes, you get an empty list. How much it can name depends on the read: with stored values (`include_inherited` left at `false`), only the channel or workspace itself can appear. Use `include_inherited=true` to see the other contributing levels.